# A conversation: getting Claude into Java and PHP code

*Junior developer:* I use Claude in claude.ai. Is what our application would call a different set of models?

*Mentor:* No. Claude Platform opens the same Claude models found in claude.ai and Claude Code to your programs. You build either on the Messages API or on Claude Managed Agents. We'll make one Messages API call from each of our codebases.

*Junior:* Where does the Java library come from?

*Mentor:* Maven Central. Declare `implementation("com.anthropic:anthropic-java:3.27.0")`. The client class lives in `com.anthropic.client.okhttp`, and the request is assembled with a builder.

```java
import com.anthropic.client.okhttp.AnthropicOkHttpClient;
import com.anthropic.models.messages.MessageCreateParams;
import com.anthropic.models.messages.Model;

static void main() {
    var client = AnthropicOkHttpClient.fromEnv();
    var message = client.messages().create(MessageCreateParams.builder()
        .model(Model.CLAUDE_OPUS_5_6)
        .maxTokens(1024)
        .addUserMessage("Hello, Claude")
        .build());
    IO.println(message.content());
}
```

*Junior:* And for our PHP site?

*Mentor:* The Anthropic PHP SDK goes in alongside Guzzle with one Composer command: `composer require "anthropic-ai/sdk" "guzzlehttp/guzzle:^7"`.

```php
<?php

require 'vendor/autoload.php';

use Anthropic\Client;
use Anthropic\Messages\Model;

$client = new Client();
$message = $client->messages->create(
    model: Model::CLAUDE_OPUS_5_6,
    maxTokens: 1024,
    messages: [['role' => 'user', 'content' => 'Hello, Claude']],
);
print_r($message->content);
```

*Junior:* Both spell it `maxTokens`, and both have a `CLAUDE_OPUS_5_6` constant for Claude Opus 5.6.

*Mentor:* Correct. The difference is access style. Java calls methods, as in `client.messages()` and `message.content()`, while PHP reads properties, as in `$client->messages` and `$message->content`, and passes named arguments. One caution about that model: organizations using zero data retention should check the data retention requirements before choosing it.